**Q: I'm writing types for `BrowserFormInputInput` in the Claude Messages API. `value` is always a string, isn't it?**

It isn't. The `value` field has the type `BrowserFormInputValue`, which can be a string, a number or a boolean, so your type needs all three. Booleans are what the `form_input` action uses for checkboxes.

`BrowserFormInputInput` is the input object for the browser toolset's `form_input` action, which sets the value of a form element. It has three fields:

- `target`, a `BrowserRefTarget` that identifies the element by reference
- `value`, the `BrowserFormInputValue` to set
- `tab_id`, an optional string or null naming the tab to act on

Only `tab_id` is marked optional, and leaving it out means the active tab.